Knitters paste a pattern into a hobby app and get it resized for a different gauge. The maker never built an eval (a scored check of model outputs) or recorded token counts, and she assumes that leaves her unable to measure what one resized pattern costs on the Claude API.

A measurement is still possible. Without an eval to run, the baseline can come from replaying a representative sample of real requests. For each task in the sample she totals four token counts, each priced separately: regular input, cache writes (1.25x input for the 5-minute duration, 2x for 1-hour), cache reads (a fraction of base input that varies by model) and output, with values taken from the pricing page.

The replay is not free. It spends real API money, so in the `/claude-api cost-optimize` workflow its expected cost is stated and her approval obtained before it runs.